**How do I structure the opening message when creating a Claude Managed Agents session in Python, and how do I print its text afterwards?**

The event has `type` set to `user.message` and a `content` list of blocks. It goes in `initial_events`, the events sent at creation in Claude Managed Agents (beta). Because the create response doesn't echo it, read it from the event list, filtering first by event type and then by block type:

```python
seeded_session = client.beta.sessions.create(
    agent=agent.id,
    environment_id=environment.id,
    initial_events=[
        {
            "type": "user.message",
            "content": [
                {"type": "text", "text": "List the files in the working directory."}
            ],
        },
    ],
)
for event in client.beta.sessions.events.list(seeded_session.id):
    if event.type == "user.message":
        for block in event.content:
            if block.type == "text":
                print(block.text)
```

Most session samples need changes on Amazon Bedrock.